**Q: Why switch a Claude Code plugin hook from a script to a prompt?**

Anthropic's hook migration guide, part of the hook-development skill in the plugin-dev toolkit, gives four reasons to prefer prompt-based hooks (an LLM evaluates written criteria) over command hooks (a shell command runs):

- **Natural language reasoning**: the LLM understands context and intent.
- **Better edge case handling**: the hook adapts to unexpected scenarios.
- **No bash scripting required**: prompt hooks are simpler to write and maintain.
- **More flexible validation**: complex logic can be handled without coding.

These are the guide's own claims about the approach. The same guide also says command hooks "still have their place" for deterministic checks, external tool integration and very fast checks.